**Egress rules for MCP Tunnels**

*We block outbound traffic by default. What needs allowing for MCP Tunnels?*

MCP Tunnels (private beta) needs three outbound paths to connect Claude to your private MCP servers:

| Component | Destination | Purpose |
|---|---|---|
| Setup (one-time) | `api.anthropic.com:443` | Tunnel provisioning |
| cloudflared, Cloudflare's tunnel agent | Cloudflare edge, port 7844 TCP/UDP (`198.41.192.0/19`, `2606:4700:a0::/44`) | Tunnel connection |
| MCP Gateway, provided by Anthropic | Your MCP servers | Upstream traffic |

Check those ranges against Cloudflare's tunnel firewall documentation, which holds the authoritative IP list. If you deploy with Helm on Kubernetes, you can enforce this egress restriction by enabling the chart's `networkPolicy` value; your cluster's CNI must support NetworkPolicy.